An upper limit of 300000 replaced one of 64000 in Claude Code 2.1.323. The two numbers are the new and old maximums of a single environment variable in Anthropic's coding tool, so values above 64000 and up to 300000 came within range with that release. The variable is `CLAUDE_CODE_OVERLOADED_RETRY_MAX_DELAY_MS`, and the Claude Code changelog lists the higher cap among the changes in version 2.1.323.